**`~/.claude/projects/<project>/memory/` in Claude Code**

This directory is where Claude Code stores local auto memory, the notes Claude writes for itself across sessions:

```text
~/.claude/projects/<project>/memory/
```

The `<project>` part is derived from the git repository. As a result, every worktree and every subdirectory of one repo uses the same auto memory directory. When you work outside a git repo, Claude Code derives the path from the project root instead.